Omar is checking a Claude Code plugin before he shares it with his research group. He runs `claude plugin validate`, and the output includes `<file>: changed while it was read`, with one of his plugin's files named at the start. He wonders whether something in the plugin is broken.

The message reports that the file changed during the read, and the recovery depends on where the message appeared. Omar got it from the validation command, so he runs that command once more:

```
claude plugin validate
```

A week later a student in the group sees the same wording, but she never ran `claude plugin validate`. Her case takes the other fix. When anything other than that command shows `<file>: changed while it was read`, the step in Claude Code is to restart the session.